**Is there a way to get real people to rate my synthetic speech from inside Claude?**

Yes. The Claude marketplace on claude.com lists a plugin called Woodstitch — Human TTS & Voice AI Evals, which is built around human judgment of text-to-speech (TTS) audio. Paid human listeners hear your audio and judge it blind. The listing describes it this way: "Paid human listeners judge your text-to-speech audio blind." The results come back with confidence intervals. Running a study spends credit on your account, up to a quote you approve first.